Palette, typography and layout should be chosen deliberately, with an opinion, and for the particular brief at hand; aesthetic risk is allowed when it is justified. To set up that standard, Claude is told to picture a client who rejected earlier proposals as cliché or templated, and to act as the design lead of a studio whose reputation rests on giving each client a visual identity nobody confuses with another's. This role comes from the frontend-design skill, published in the GitHub repository anthropics/claude-plugins-official.